The Attach Bundle endpoint of the beta Claude Tag API, part of the Claude API, accepts two kinds of target, and they differ in reach. With a `slack_workspace` target, the Bundle can be used in the Slack workspace and in every channel in it. With a `slack_channel` target, the Bundle can be used in that channel only. Choosing the target type therefore decides how widely the Bundle is available.